Farm-equipment dealers quiz a parts assistant whose system prompt holds a long service catalog. Prompt caching works until a dealer picks a branch, at which point the app adds "The dealer is ordering for the Fresno branch" to the system prompt and the next request misses the cache.

The cause is how Claude API prompt caching matches requests. It hashes the request prefix in a fixed order: `tools`, then `system`, then `messages`. A hit needs that prefix to equal a recent request's byte for byte, up to the cache breakpoint. Since `system` sits near the start, one extra sentence yields a different hash, and the system prompt plus every cached message after it is missed.

On a supported model such as Claude Opus 5.6, leave `system` untouched and append the sentence to `messages` as a mid-conversation system message, `{"role": "system", "content": "The dealer is ordering for the Fresno branch."}`.